**A rollout checklist item that is easy to miss**

Setting a Claude Enterprise plugin's organization-wide value does not finish a move out of pilot. Any value still held by the pilot group keeps applying to its members, so a group left at `available` stays at `available` even after the organization goes to `required`. Once the organization-wide value is in place, remove the group's value with the Plugins API call `DELETE /v1/organizations/plugins/{plugin_id}/installation_settings/{target}`. The cleanup is needed because group installation settings replace the organization-wide value for their members and do not add to it.